A freelancer named Diego looks after a PHP booking site for a chain of dance studios and also writes the studios' staff app in Kotlin. The owner wants AI applications to read class schedules. Diego wonders whether his two languages are rated the same as the more commonly mentioned ones.

Both have official Model Context Protocol (MCP) SDKs, and in the 2026-07-28 MCP documentation the PHP and Kotlin SDKs are Tier 3. A tier is a classification based on feature completeness, protocol support, and maintenance commitment, and the SDK Tiering System page explains what each one means. Tier 3 SDKs still support what all official SDKs support: servers that expose tools, resources, and prompts, clients that connect to any MCP server, local and remote transports, and type safety. Diego can start at php.sdk.modelcontextprotocol.io and kotlin.sdk.modelcontextprotocol.io, checking the supported protocol revisions there.